**Do I need the trailing `/*` on a `serverUrl` entry?**

I wrote our Claude Code allowlist entry as just the bare domain, hoping that limits it to the root path. Does leaving off the path make it stricter?

It doesn't. In Claude Code's `allowedMcpServers` and `deniedMcpServers` lists, a `serverUrl` pattern without a path matches any path. These two entries allow the same remote MCP servers:

```json
{ "serverUrl": "https://mcp.example.com" }
{ "serverUrl": "https://mcp.example.com/*" }
```

Each one covers every path on `mcp.example.com`, so a server at `https://mcp.example.com/api` passes under either form. Both are also limited to port 443, the default for `https`, because the hostname is written out in full and the pattern names no port.